**To save on image size I'd like to crop or squash screenshots into whatever dimensions are handy per call. Any constraints?**

There are two, for a driver on the beta computer toolset in the Python or TypeScript SDK whose screenshots differ in size from the display. Choose a single size and use it for every full screenshot in the session. Give that size the same aspect ratio as the display.

Claude's points, on supported models such as `claude-opus-5-6`, are pixel positions in the screenshots you return, and your driver converts them to display pixels. For a 2560x1440 display, 1280x720 screenshots fit both rules, with a factor of two on each axis. When Claude sends `[640, 360]`, the driver acts at display pixel `(1280, 720)`.